`WorkSecret` (Go), `workSecret` (TypeScript) and `work_secret` (Python) name the same item-handler argument in Claude Managed Agents self-hosted sandboxes, where tools run on your own infrastructure. The argument carries the `secret` of a work item, which is a unit of work claimed from the environment's queue. The worker uses that value to mount the session's memory stores, so pass it on every call. Without it, a session that has memory stores fails at claim time.

```
Python:     work_secret=work.secret
TypeScript: workSecret: work.secret
Go:         WorkSecret: item.Secret
```

The secret is a per-session credential and should never be logged.